**Q: I saw something called Fullstory in the Claude marketplace. What does it actually do?**

Fullstory is a connector listed on the Claude marketplace, and its tagline there is "Product analytics with receipts." It connects Claude to your Fullstory behavioral data, so Claude can build segments, compute metrics and analyze conversions from it. The "receipts" part refers to the next step: after the numbers come back, Claude can pull the real user sessions that back them up. In practice, you get a figure such as a conversion result together with the sessions behind it.